**The `external_storage` object returned on success**

An object of `"type": "external_storage"` is what the Claude API's beta Create External Storage endpoint (`POST /v1/organizations/external_storage`, beta header `efs-2026-10-01`) returns with HTTP 200. It describes the newly registered bucket, whose status starts as `pending_configuration`. A sample response:

```json
{
  "id": "estrg_01SDCCSbTxrXDpWc1phhtcfK",
  "created_at": "2024-10-30T23:58:27.427722Z",
  "display_name": "display_name",
  "provider_config": {
    "account_id": "111122223333",
    "bucket_name": "acme-safety-retention",
    "region": "us-east-1",
    "type": "aws"
  },
  "setup_template_version": "2",
  "status": {
    "type": "pending_configuration"
  },
  "type": "external_storage",
  "updated_at": "2024-10-30T23:58:27.427722Z",
  "user_profile_id": "uprof_01SDCCSbTxrXDpWc1phhtcfK"
}
```

Through Claude Platform on AWS, storage of provider type `aws` uses its bucket ARN as `id` instead of an `estrg_` ID.